Code with Claude London, Anthropic's event on May 19, 2026, featured customer talks from Spotify and Base44. Spotify's talk was titled "Coding is no longer the constraint: Scaling devex to teams and agents at Spotify." Base44's was titled "From one person to 80: Scaling a hypergrowth engineering org with Claude Code."